Writers at a pub-quiz supplier want a "late 2026" round, and the developer plans to get fresher knowledge by upgrading from Claude Fable 5.1 to Claude Fable 5.2.

That upgrade leaves the date where it was. The reliable knowledge cutoff, the point through which a model's knowledge is most extensive and reliable, is June 2026 for Claude Fable 5.1, Claude Fable 5.2 and Claude Haiku 5.5 alike. Claude Opus 5.6 and Claude Sonnet 5.6 reach October 2026, which makes them the better match for questions about July through October. November and December 2026 lie beyond all five cutoffs.

Thinking mode is the same on either candidate. Adaptive thinking, where the model decides how much to think, is always on for Opus 5.6 and Sonnet 5.6, as for both Fable models. Haiku 5.5 is marked adaptive without "always on".